# Decision guide: schedule Claude, tag it, or build with it

Anthropic's Claude for sales page shows several ways to put Claude to work on sales tasks. The choice turns on what triggers the work and who it serves.

**Is the work tied to one seller's calendar and repeated daily?** A scheduled Claude task fits. In Anthropic's example, the task reads the calendar every morning, picks out each external meeting, and delivers a brief to Slack. Each brief holds attendee bios, the seller's last email threads, open HubSpot opportunities, recent company news and three talking points.

**Does the question come up on demand, among people sharing a deal?** Claude Tag, which is in beta, works like a shared teammate in every deal channel. Tagging @Claude brings a catch-up on where deals stand, what the customer asked for on the last call, or a draft mutual action plan. Managers and sellers draw on the same context. Larger jobs like a quarterly business review run in the background and can be shared in a thread.

**Should Claude sit inside your own sales platform or product?** Developers embed it through the API and Agent SDK. Anthropic lists three capabilities for this route:

- **Tools:** MCP connects Claude to CRM, engagement and conversation-intelligence workflows.
- **Parallel work:** subagents, meaning agents specialized for one job, take on tasks like account enrichment, call scoring and outreach drafting.
- **Controls:** agents run in sandboxed containers, with credential isolation, network controls and audit logging supported by the SDK.